Reviewing a teammate's file-reading function for a library catalog cleaner, a developer saw that it read a whole export and sent everything back to Claude. The teammate reasoned that the size cap was already declared in the request, so nothing else was needed.

The cap in question is `max_characters`, an optional setting on Claude's text editor tool, compatible only with `text_editor_20250728` and later versions. Because the tool is client-side, the application runs each `view` command itself, and the trimming is part of that job. After reading the file, the code truncates the contents to the configured number of characters and only then returns them to Claude in a `tool_result` content block. For a definition containing `"max_characters": 10000`, the Python handler needs a step like this:

```python
with open(path) as f:
    contents = f.read()[:10000]
```

The number in the handler should match the number in the tool definition.